**Surfacing a test failure while the rest of the suite runs**

One test fails halfway through a long run that an async tool call started, and Claude could use that news before the suite ends. The application can pass it along under the original call's ID:

```json
{
  "type": "tool_result",
  "tool_use_id": "toolu_01",
  "content": "Job 12: 120 of 228 tests done so far. FAILED test_login",
  "status": "running"
}
```

Sending one of these per log line would be costly, since each means a Claude API request plus a response. Gathering the lines that accumulated since the previous request into one block avoids that. This late result with `"status": "running"` is a progress update.